One streaming request was enough for a full web search round trip in the Claude Messages API example with Claude Opus 5.6. The search call, the results it returned, and the final weather answer all came through a single stream of server-sent events. That stream finished with `message_stop`, and the `message_delta` event just before it gave the `stop_reason` as `end_turn`.